**The wind-farm simulation has nowhere to report back**

To keep requests small, a wind-farm planning tool deletes everything older than each summary in its Claude Messages API conversation. The summaries are `compaction` blocks from compaction at a token threshold (the `compact_20260112` edit). Now the team is adding an airflow simulation as an async tool, a call that can still be running while the conversation moves on.

The deletion step needs a condition. Normally, messages that come before a `compaction` block can be dropped. If an async call was still running at the block, though, those earlier messages must be kept so that the call can still accept results. They must also be kept after the call ends, so the simulation finishing is not a signal to delete them. The developer records whether any call was running when each block was produced and skips the deletion when one was.